**Keeping an edited S3 file from a Bedrock agent session**

Suppose an agent edits a file that was copied from S3 into its sandbox and the edits need to be kept. In Claude Managed Agents on Amazon Bedrock (beta), the agent should save the file into an S3 folder mounted in `read_write` mode. The folder is mounted on each sandbox start and is declared as an `s3_mount` resource. The single file behaves differently: it is copied at the first start, then recopied at a later start only when the copy no longer exists. That one-file copy is the `s3_object` resource.